**In the Clinical Trial Forecast skill, who actually fills in the {{placeholder}} bits of the prompts?**

A script does. In the Clinical Trial Forecast skill, from the anthropics/life-sciences repository, the helper agents that run each step do not fill the placeholders in `prompts/` by hand. Instead, `scripts/ft_tools.py` writes out each step's whole prompt to a file, with every `{{placeholder}}` already replaced by values taken from `project.json` and from the files on disk. The step's brief, meaning the instructions a helper receives for that step, names the finished file. The helper's job is to read that file and follow it.